# How to search your configuration for text that 0.20.0 rejects

Several blockers in an upgrade of self-hosted Claude Managed Agents to 0.20.0 are visible as plain text. Run these searches in the directory that holds your settings and agent definitions, then read each match.

```bash
grep -rn "http://" .
grep -rn "@" .
grep -rn "ant__" .
```

1. **`http://` matches (from 0.17.0 or earlier).** The server doesn't start if an `issuer_url` or a secret manager address uses it, and variables such as `AWS_ENDPOINT_URL` count. Move these to HTTPS.
2. **`@` matches (from 0.16.0 or earlier).** Look for an `@` after the host. Encode it as `%40` in the server's `ANTHROPIC_BASE_URL`, AWS endpoint, or credential profile's `base_url`. An `issuer_url` needs a different remedy: an address without one, obtained from the identity provider.
3. **`ant__` matches (from 0.17.0 or earlier).** An agent with a custom tool named with this prefix can't start sessions.

Three more checks apply from 0.17.0 or earlier and need reading rather than a pattern:

- **Skill versions.** Compare how a coordinator and its subagents write each skill's version. Any difference blocks sessions, even `latest` against the newest number. Choose one value and point the coordinator to the updated subagents.
- **Database connection strings.** If you wrote them yourself or use a connection pooler, check them, because some forms stop the migration or the server.
- **Dotless hostnames on Docker Compose.** A name such as `proxy` stops resolving. If it appears in an `issuer_url`, a vault credential, or a URL that an existing session uses, keep it, because tokens and credentials depend on it. Map it under `extra_hosts` in `docker-compose.yml` for `cma-server` and any `cma-egress` service. Replace other dotless names for outside hosts with fully qualified names.